The snowflake-api skill's reference, part of the Snowflake plugin in Anthropic's claude-tag-plugins repository, lists four headers that every Snowflake SQL API v2 request needs: a bearer token, a JSON content type, a JSON accept type and a user agent. It warns that requests sent without a `User-Agent` are rejected.

```
Authorization: Bearer ${SNOWFLAKE_TOKEN}
Content-Type: application/json
Accept: application/json
User-Agent: <name>/<version>
```